**Adding a custom connector in Claude**

A custom connector links Claude to a remote MCP server. To add one:

1. Click "Add," hover over "Custom," and select "Web."
2. Enter a name, which users see in the connectors list.
3. Add the remote MCP server URL and click "Continue."
4. Review the authentication settings Claude detected, change them if needed, and click "Continue."
5. Set the Authentication, OAuth client, and Request headers options as the server requires.
6. Click "Add," then follow the same connection process as for directory connectors.

Connect only to servers from trusted organizations.